`thinking` blocks are where Claude Sonnet 5.6 delivers any progress update longer than a sentence or two. A progress update is what the model writes between tool calls. Claude Sonnet 5, Sonnet 4.6, Sonnet 4.5, Sonnet 4, Haiku 5.5 and Haiku 4.5 return such updates in `text` blocks. Since a Sonnet 5.6 thinking block has no text by default, a migrated Messages API interface stops showing the longer updates. An interface that showed updates on Claude Sonnet 5.5 with the `between_tools` thinking type stops showing them as well.